**Turning scenario numbers into an operational meaning**

Bars and totals show size, but a decision maker usually wants to know what a scenario would do to the running of the organization. In the budget scenario chart that Claude draws in chat, that answer comes from clicking the scenario: a single sentence appears underneath and states the operational consequence. Spotting which spending categories fall takes no click at all, because the chart marks each of them with a flag.